An IT lead at a design agency, Samir, manages Claude Desktop through the Claude apps gateway. He wants policy control over whether staff use their own plugin marketplaces and upload plugins, and he is puzzled that organization plugin settings have no effect on a few laptops.

Claude Code 2.1.260 (September 3, 2026) bears on both points. It added gateway support for newer Claude Desktop keys in `desktop` policy blocks, including `userPluginMarketplacesEnabled` and `userPluginUploadsEnabled`. Samir puts those keys in the `desktop` block of his policy.

The release also changed the gateway to send `orgPluginSettings` in list form. Claude Desktop 1.15200.0 and later read that form, and older desktops ignore it, so the unaffected laptops may need a Claude Desktop update. Spelling matters too: the gateway refuses to start, naming the field, when a `desktop` policy misspells a field in a nested object of an `orgPluginSettings` entry.